A disabled `advisor` setting ends an agent's access to its advisor, the model that a session's primary thread consults mid-turn in Claude Managed Agents (beta). For an agent that already has the `multiagent_20261001` type, send the value explicitly in an agent update:

```json
{
  "multiagent": {
    "type": "multiagent_20261001",
    "advisor": { "type": "disabled" }
  }
}
```

`subagents` and `workflows` are absent from this block, so they keep their stored values. The same rule covers `advisor` itself: an update with no `advisor` setting leaves the advisor enabled. The `multiagent_20261001` type and advisor models aren't available on Amazon Bedrock.